**Routes and custom connectors in a Claude Enterprise MCP tunnel**

A route and a custom connector are the two pieces that let a running MCP tunnel in Claude Enterprise serve one more MCP server. The route is an entry in the tunnel stack (the software you run on your clusters or hosts) that maps a name to the server's internal URL. The custom connector is added in claude.ai by someone with the Owner or Primary Owner role. A server that is already routed needs just the connector step.